**A hook failure that is logged only on the orchestrator**

Sometimes a Claude Code `spawn-runner` hook exits with a non-zero code, no session is failed, the orchestrator's local log is the only record, and the server asks for the spawn again after the `--expected-spawn-seconds` lease runs out. That is how the on-demand runner orchestrator in self-hosted environments (public beta on Team and Enterprise plans) handles a failed pre-warming request, the kind of spawn request that starts a standby runner before any particular session needs it.